# Walkthrough: checking a renamed MCP tunnel install managed by Argo CD

Suppose Argo CD deploys your Claude Enterprise MCP tunnel under the install name `billing-tunnel`. Argo CD installs follow the Helm instructions wherever the tool has none of its own, and the install's name replaces the default `mcp-tunnel` in each command. If the tunnel is a research preview one, confirm release 3.0.0 or later first.

Start by listing the gateway pods and filtering the tunnel client's log:

```bash
kubectl -n billing-tunnel get pods -l app.kubernetes.io/component=gateway
kubectl -n billing-tunnel logs -l app.kubernetes.io/component=gateway -c tunnel-client --prefix --tail=-1 |
  grep -E "relay authenticated|at capacity"
```

A good result has three parts. All pods show `2/2` under `READY`. The `relay authenticated` lines, which record that Anthropic accepted the connect token, include your route names. The text `at capacity` doesn't appear.

Other results each have a next move:

- Output is empty in the first seconds: repeat the search.
- `relay authenticated` remains absent: work through the case of a tunnel client that never connects.
- A pod doesn't reach `2/2`: work through the case of a rollout that doesn't finish.
- One of your route names isn't listed: add the route.

When the check passes but a request from claude.ai later fails, drop the filter and read 15 minutes from both containers, the tunnel client and the proxy:

```bash
kubectl -n billing-tunnel logs -l app.kubernetes.io/component=gateway -c tunnel-client --prefix --tail=-1 --since=15m
kubectl -n billing-tunnel logs -l app.kubernetes.io/component=gateway -c mcp-proxy --prefix --tail=-1 --since=15m
```

A Docker Compose install gets the same two logs from `docker compose logs --since 15m tunnel-client` and `docker compose logs --since 15m mcp-proxy`.